An architecture firm opened a site office, and staff there see a page titled **Your current network can’t access this organization** when they open Claude. They ask their IT contact, who is an admin in the firm's Claude Enterprise organization, to approve the new network, and the admin can't make the change.

The cause is the role. In a Claude Enterprise organization, admins can't change the list used by IP allowlisting (beta). Only an owner or primary owner can.

The request should go to one of them. That person opens **Organization and access** under **Organization settings** in claude.ai, clicks **Add IP range**, enters the site office's public address, presses Enter, clicks **Save** and confirms. Any lockout recovery step meant for an "admin or owner" likewise means an owner or primary owner in Claude Enterprise.